Jonas, a junior developer in his first week, pasted his key into the project's `.env` file and started his agent script. It stopped with `Not logged in`. His teammate saw `Invalid API key` on her laptop the same morning.

For authentication errors like these in the Claude Agent SDK, in Python or TypeScript, the thing to check is that the `ANTHROPIC_API_KEY` environment variable is set in the shell where the agent runs. The SDK reads the key from the environment of the process running the agent and does not load `.env` files automatically. On macOS or Linux:

```bash
export ANTHROPIC_API_KEY=your-api-key
```

In Windows PowerShell:

```powershell
$env:ANTHROPIC_API_KEY = "your-api-key"
```

Jonas then reruns the agent from that same shell. If he prefers to keep the key in `.env`, he has to load it himself before calling the SDK, for example with the `dotenv` package. API keys come from the Claude Console.